# Decision guide: reading Claude Tag's organization-level refusals in Slack

When Claude Tag (Claude working inside a paired Slack workspace) declines to respond for an organization-wide reason, the wording identifies the cause. Match the text before changing any setting.

| Claude says | What it indicates |
| :- | :- |
| "Claude Tag has been turned off for your Claude organization (the one this Slack workspace is connected to). A Claude admin for that organization can turn it back on in Claude admin settings." | The **Enable Claude Tag in Slack** switch is off in admin settings, or the organization isn't enabled for Claude Tag. |
| "Claude Tag is unavailable because Routines aren't enabled for your organization. Admins can manage Routines at claude.ai → Admin settings → Capabilities → Remote sessions." | The **Scheduled tasks** switch is off, or a restriction on the organization blocks Claude Tag. |
| "Couldn't verify your organization's settings right now. Please try again in a moment." | The check of the scheduled tasks setting didn't complete. |
| "Claude isn't available for organizations with restricted compliance settings." | A restricted compliance configuration blocks Claude Tag. |

Three details prevent misreadings.

"Routines" in the second reply is that message's name for scheduled tasks. Everyone who mentions Claude in a channel or sends it a DM receives the reply, and Claude performs no work.

The third reply doesn't show that scheduled tasks are off. Wait a moment and mention Claude again.

The fourth wording is the one a channel mention receives. Other Claude Tag actions in the same organization return similar messages, recognizable by their ending: "not available for organizations with restricted compliance settings."